Claude Opus 4.6 and Claude Opus 5 are the two models known to lack fast mode on Claude Models on Google Cloud (Anthropic managed). With Claude Opus 4.6, this field makes the request return a 400:

```json
{ "speed": "fast" }
```

Claude Opus 5 has fast mode only on the Claude API, in Messages and Managed Agents. Claude Opus 5.5, Claude Fable 5.2 and Claude Mythos 5.2 do have fast mode on the platform, and every remaining model is unconfirmed.